`show_widget`, the Visualizer tool, is what the `tres-tx-story` skill in the TRES Finance plugin for Claude Code uses to display a transaction's flow diagram. The output is an HTML widget containing an inline SVG. Before a single SVG element is written, the skill requires a pre-render checklist in three parts: A, prepare all label strings; B, count the arrows and calculate the SVG height; and C, lay out the arrow Y positions.